Beyond revenue growth and margin expansion, a private equity value creation plan can draw on a third group of five levers aimed at strategic or multiple expansion. They are forming a board and improving reporting (ESG / governance), making key hires to professionalize the company (management upgrades), building a brand and category leadership (market positioning), moving from project work to recurring or subscription revenue, and building a platform through add-ons and tuck-ins. Anthropic's value-creation-plan skill, in the anthropics/financial-services repository, defines this group.